# Briefing: prompts and allowed tools in Claude Code Action review workflows

In the PR review examples of the anthropics/claude-code-action solutions guide, two inputs to `anthropics/claude-code-action@v1` shape the review. The `prompt` says what Claude should do, and `claude_args` lists tools through `--allowedTools`.

**Context lines.** The guide's advice is to always include the repository and the pull request number in the prompt:

```
REPO: ${{ github.repository }}
PR NUMBER: ${{ github.event.pull_request.number }}
```

**Review focus.** The basic auto-review prompt directs attention to code quality and best practices, potential bugs or issues, security implications and performance considerations. It also tells Claude that the PR branch is already checked out in the current working directory. The path-filtered "Review Critical Files" prompt instead requests a security-focused review covering authentication and authorization flows, input validation and sanitization, SQL injection or XSS vulnerabilities, and API security best practices, with findings posted as PR comments.

**Posting instructions.** The basic prompt assigns `gh pr comment` to top-level feedback and `mcp__github_inline_comment__create_inline_comment`, with `confirmed: true`, to specific code issues. Its last line reads "Only post GitHub comments - don't submit review text as messages."

**Tool lists.** The automatic review examples, with and without progress tracking, share four entries:

```
--allowedTools "mcp__github_inline_comment__create_inline_comment,Bash(gh pr comment:*),Bash(gh pr diff:*),Bash(gh pr view:*)"
```

The "Review Critical Files" example allows just two, leaving out `Bash(gh pr diff:*)` and `Bash(gh pr view:*)`:

```
--allowedTools "mcp__github_inline_comment__create_inline_comment,Bash(gh pr comment:*)"
```